**Decision guide: shaping a Claude usage query**

The beta Usage and Cost Analytics API answers different questions depending on filters, grouping, and time buckets. The choices below use `client.beta.organization.analytics.usage.list` in the Anthropic Python SDK.

**"How does one key's traffic divide across service tiers?"** Filter and group. In a Claude Console organization, obtain the IDs from the Claude Console or from the List API Keys and List Workspaces endpoints.

```python
rows = client.beta.organization.analytics.usage.list(
    starting_at="2026-09-01T00:00:00Z",
    ending_at="2026-09-08T00:00:00Z",
    workspace_ids=["wrkspc_01JwQvzr7rXLA5AGx3HKfFUJ"],
    api_key_ids=["apikey_01Rj2N8SVvo6BePZj99NhmiT"],
    group_by=["service_tier"],
)
```

Each tier gets a row for the week. Read `row.group.service_tier` and `row.usage.total_tokens`.

**"Which users, service accounts, and API keys call most often?"** Group by `actor`, the identity each request is attributed to, and rank by requests.

```python
rows = client.beta.organization.analytics.usage.list(
    starting_at="2026-09-01T00:00:00Z",
    ending_at="2026-10-01T00:00:00Z",
    group_by=["actor"],
    order_by="requests",
    limit=25,
)
```

The values of interest are `row.group.actor` and `row.usage.requests`.

**"When did usage change?"** Add `time_bucket_width` with `1m`, `1h`, or `1d`, together with `order_by="time"`. Any bucket width requires an explicit `ending_at`. Per-minute buckets suit a short window only, because a `1m` request is capped at 24 hours.

**Choosing the edges.** Place both timestamps on boundaries to get exactly the intended window. The API rounds each one down to a UTC bucket boundary, or to the hour for unbucketed queries such as the two above. Under `1h` buckets, 10:43 becomes 10:00 and 15:43 becomes 15:00, so the final 43 minutes are not covered.